While sketching a meal-planning service for a catering company, Anselm draws a request that holds only a prompt and wonders how the Claude API will tell his laptop experiments apart from the company's nightly menu job.

The answer is the credential. Every request to the Claude API carries one, and it tells the API who is calling. That caller can be a person, such as Anselm, or a service account, a named identity in the organization that isn't a person.

On his own computer, Anselm signs in with `ant auth login`, and his requests arrive as him in one workspace. The nightly job runs on a server with an identity provider, a service that gives a workload a signed token saying what it is, so it can use Workload Identity Federation and arrive as a service account. Both methods are for organizations in the Claude Console (`platform.claude.com`).